Two neighborhood charities merged last year, and their staff still use addresses from the two original web domains. The administrator setting up Claude, Jonas, thinks he must migrate everyone to a single domain before inviting them, a project he estimates at a month.

He can skip that migration as far as Claude is concerned. On a Claude for nonprofits team, members don't all need to have the same email domain, so staff from both former organizations can keep their addresses. Anthropic's guidance on allowed email domains explains the topic further.

One address does matter during setup. Nonprofit pricing on a Team plan is applied while signed in with the email address used for verification, so Jonas notes which address went on the form for Goodstack, Anthropic's verification partner, and uses it for that step.